**Choosing the event for the text you want to change in Claude Code**

Claude reads more than what the user types, and a Claude Code mod has a separate event for each of the other pieces. When the target is the text of a skill, register a hook (an event handler) on `skill.prompt`. For the context that goes out with the first message, the event is `prompt.context`. To work on the system prompt one section at a time, handle `prompt.section`. The prompt a user submits is handled separately, by `prompt.submit`.